Some requests to Claude Models on Google Cloud (Google managed) shouldn't receive zero data retention (ZDR), such as those from a platform's customers who aren't eligible and who use models covered by the platform's terms. Those requests belong in a new Google Cloud project, configured for the 30-day data retention requirement of the models it calls. The order of steps matters: the Anthropic account team is asked to keep ZDR off the project, they confirm, and only afterward can the project be linked in the Verification Portal.